**Comparison: Notability Learn users and other Notability users**

Notability is a note-taking app in which millions of students and professionals write by hand, type or record audio. Some of them use Notability Learn, the AI study layer in which Claude produces flashcards, quizzes and summaries from a student's own notes. Notability compared how these users behave with how its wider user base behaves.

| Measure (April 2026 cohort) | Learn users | Comparison group |
|---|---|---|
| Returned the following week | 85% | 58% (baseline) |
| Still active at week eight | 57% | 37% (all Notability users) |

Notability's analysis found three further patterns. Students who view Learn's summaries and answer its questions stay with the app longer. They spend 90% more time in Notability. Their quiz accuracy also climbs the more they study with Learn.

The two groups differed before Learn entered the picture, and the company says so. "Students who reach for Learn are already more motivated than the average note-opener," said Matt Todd, Senior Engineer at Notability. The gaps in the table should be read with that caution attached.

Anthropic's customer story on Notability also gives the scale of use behind these results. Roughly 273,000 students answered a study question in April 2026 alone. Over the year that the story covers, students answered 220 million quiz questions, or about 600,000 a day, and every question came directly from a student's own notes. Smart Notes summaries, which Claude builds from audio recordings, were viewed more than 1 million times in the same period.